Mei likes checking on her Claude Code sessions from her phone, so she had her project's settings file switch that connection on at launch. After an update, it stopped starting by itself.

The feature is Remote Control, which lets web and mobile clients attach to a session, and its auto-start rules changed in Claude Code 2.1.222 (August 4, 2026). From that release, repo-local settings could no longer turn auto-start on. This applies to both `.claude/settings.json` and `.claude/settings.local.json`.

To get it back, Mei enables auto-start at user scope by running `/config`.

Repo-local files kept one power: they can still turn auto-start off. If Mei enables it for her user and one project still doesn't start Remote Control, those two files in that repository are worth checking.